People in a Zoom meeting can follow the discussion without taking their own notes when an automated recap and a list of next steps are produced for them. Claude helps generate that output, according to Anthropic's case study on Zoom. The recaps and follow-up items appear through two features of Zoom's AI assistant, Zoom AI Companion: Meeting Summaries and meeting next steps.